# How to connect a TypeScript MCP server to Claude for Desktop

Claude for Desktop is an MCP host: an application that launches Model Context Protocol servers and connects to them. These steps attach a TypeScript weather server that runs on Node.

1. **Update the app.** Install Claude for Desktop from https://claude.ai/download, or bring an existing installation up to the latest version.

2. **Build the server.** In the project folder, run `npm run build`. Claude for Desktop starts the built file `build/index.js` with `node`, so the build has to exist first.

3. **Open the configuration file.** It is named `claude_desktop_config.json`, and its location depends on the operating system. Create it if it is not there yet.

   | Platform | Location |
   |---|---|
   | macOS | `~/Library/Application Support/Claude/claude_desktop_config.json` |
   | Linux | `~/.config/Claude/claude_desktop_config.json` |
   | Windows | `$env:AppData\Claude\claude_desktop_config.json` |

4. **Add the server under `mcpServers`.** On macOS or Linux the entry looks like this, with the placeholder replaced by the real folder:

   ```json
   {
     "mcpServers": {
       "weather": {
         "command": "node",
         "args": ["/ABSOLUTE/PATH/TO/PARENT/FOLDER/weather/build/index.js"]
       }
     }
   }
   ```

   The entry declares an MCP server called "weather" and instructs the app to start it with `node /ABSOLUTE/PATH/TO/PARENT/FOLDER/weather/build/index.js`.

5. **Save and restart.** Restart Claude for Desktop after saving the file. The app displays its MCP UI elements only once at least one server is configured properly.